Terraform 1.11 is the earliest version that lets a user set write-only secrets on Anthropic resources, while Terraform 1.0 is the general minimum. An installation at 1.0 or above but below 1.11 meets the basic requirement and cannot set such secrets. Both numbers are the stated requirements of the Anthropic Terraform provider in the anthropics/terraform-provider-anthropic repository.